`allowedPluginMarketplaces` is the configuration list of plugin marketplaces that Claude Desktop on 3P fetches. A marketplace is a `marketplace.json` catalog of Claude plugins. Each fetch happens on the host operating system, outside the sandbox VM. The credential configured for a marketplace serves this fetch alone: Claude Desktop never passes it into the VM and never exposes it to the model. Every device needs network access to the marketplace's host, but an administrator doesn't have to add that host to `allowedEgressHosts`.